With a model upgrade still ahead, a developer builds an eval so that the Claude app's behavior can be measured around the change. After `/claude-api build-eval` has delivered the eval and its baseline score, the upgrade itself remains to be carried out. Provided the app has not already moved to the newer model, the claude-api skill workflow to run next is `/claude-api migrate`.